While copying rules from an old `managed-settings.json` into a central console, Beatriz, a platform engineer at a publishing house, notices several entries that begin with two slashes. She considers a find-and-replace across the whole file.

A blanket replacement would be wrong, because the rule depends on where the entry sits. When moving Claude Code managed settings into the Enterprise Admin Console, she removes one slash from any entry under `sandbox` or in `disabledMcpjsonServers` that starts with `//`, since Claude Code ignores such an entry. In `sandbox.filesystem.denyRead`, for example, an entry written as `//srv/drafts` becomes `/srv/drafts`.

Deny and ask rules, such as those in `permissions.deny` and `permissions.ask`, are different. There she leaves `//` exactly as it is when she copies them into the JSON on the **Claude Code** page.